**Overriding the `processWrapper` launcher in Claude Code**

*My settings name one launcher in `processWrapper`, but I want to try another without touching the file. Possible? And will background sessions pick it up?*

The `CLAUDE_CODE_PROCESS_WRAPPER` variable is the per-session override, and it takes precedence over the `processWrapper` key. That key, supported on macOS and Linux in Claude Code v2.1.210 or later, places a corporate launcher command ahead of the background processes Claude Code starts.

Background sessions follow their own rule: they use whichever launcher the background service was started with. So if a background session runs under a different launcher than you expected, check which one was in effect when that service started.